A recovery specialist at a Medicaid plan wants to find members who also had Medicare during the same months, and he looks for a dedicated table of other insurance. The fraud-detection skill in Anthropic's anthropics/healthcare repository has none. Its LOAD-CLAIMS.md guide encodes COB/TPL (coordination of benefits and third-party liability) in the `enrollment` table, which holds one row per contiguous coverage span. The other-coverage record is a second span for the same `bene_id` whose `[effective_from, effective_to]` range overlaps the primary span but carries a different `program`. The guide's example is a `medicare` span alongside the payer's `medicaid` span. That pattern is what detector D21 scans for. All three conditions define the record: the same `bene_id`, overlapping dates, and a `program` value that differs from the primary span's.